The context window of Claude Mythos 5.1 holds 1M tokens. On the current tokenizer, which arrived with Claude Opus 4.7, that amount is roughly 555k words or 2.5M Unicode characters. Older conversions give a different figure: models before Claude Opus 4.7 fit about 750k words in 1M tokens. For a smaller window, 200k tokens is roughly 150k words.